A fitness app's developer wrote a script that stripped a discontinued scheduling plugin from every Claude setup it could find. The script reported success, but the plugin still loads for Claude in the trainers' Slack channel.

The script walked through Claude Tag Bundles using the Claude Tag API, a beta for Claude Enterprise organizations only. Bundles give Claude tools in the Slack channels and workspaces they are attached to, but listing them and reading their plugins can miss other places where a plugin is attached. Those places include:

- all of Slack
- a Slack workspace
- a Slack channel where an admin or a member added the plugin

To finish, he opens claude.ai and removes the plugin from each such place, starting with the trainers' channel. A session that was already running might keep the plugin even after those removals.